Adding a plugin to a Claude Tag Bundle, which gives Claude tools in Slack, works by ID, and the request is refused when the plugin doesn't meet the conditions for adding plugins. This applies to the Claude Tag API, a beta limited to Claude Enterprise organizations. For a plugin published by your own organization, the `plugin_` ID comes from a separate place: the `id` field in a Plugins API listing filtered by `owner_type=organization`.